"One connection object per worker feels safer," reasons the author of a beekeeping logbook, whose Java backend has Claude turn hive inspection notes into summaries. Each of its twelve workers therefore builds a private Claude client on startup.

With the Anthropic Java SDK, an application should create a single client. Every client brings its own connection pool and its own thread pools, and these work more efficiently when requests share them. Twelve clients mean twelve separate sets of pools.

Build the client once and hand the same instance to each worker:

```java
AnthropicClient client = AnthropicOkHttpClient.fromEnv();
```

A worker that temporarily needs other settings still has no reason to build its own. It can call `withOptions()` on the shared client, which applies the changed configuration while reusing those same pools.